**Code review: cost handling in a Claude API document summarizer (TypeScript)**

The pull request sends the same large document to `claude-opus-5-6` on every call and logs a cost estimate first. After review, the code reads:

```typescript
const messages = [
  { role: "user" as const, content: "Summarize the key points" },
];

const countResponse = await client.messages.countTokens({
  model: "claude-opus-5-6",
  messages: messages,
  system: largeDocumentText,
});
console.log(countResponse.input_tokens);

const response = await client.messages.create({
  model: "claude-opus-5-6",
  max_tokens: 16000,
  cache_control: { type: "ephemeral" },
  system: largeDocumentText,
  messages: messages,
});
```

**Comment 1: caching was missing.** The first draft had no `cache_control`, although `largeDocumentText` repeats on each call. The fix is one top-level line, `cache_control: { type: "ephemeral" }`. That turns on automatic prompt caching, under which the API caches the last cacheable block. No simpler way to use caching exists.

**Comment 2: the count left out the system prompt.** The draft passed only `model` and `messages` to `client.messages.countTokens`, the method that measures input before a request is sent. Because the document lives in `system`, that parameter belongs in the counting call too. The number is then read from `countResponse.input_tokens`.

**Comment 3: a shared discount constant.** The draft defined one cache discount for every model that the service might call. It was removed, because the price of a cache read depends on the model. Any projection of savings has to use the rate of the model being called.